Marcus, who runs a small online store and does his own development, writes prompts for Claude Code like recipes: open this file, search for that word, run this command. Writing them takes a long time, and he often guesses the wrong file.

Claude Code works well when you delegate to it as you would to a capable colleague. Give context and direction, then let Claude work out the details. For his payment bug, Marcus describes who is affected, points to the area, and states the goal:

```text
The checkout flow is broken for users with expired cards.
The relevant code is in src/payments/. Can you investigate and fix it?
```

He doesn't need to specify which files to read or what commands to run, because Claude figures that out.